# Help desk thread: a PHI question appeared in the Verification Portal

**Request.** Our company has a Business Associate Agreement (BAA) with Anthropic, and that coverage relies on Legacy Zero Data Retention (ZDR). We want the beta of Enterprise Frontier Safeguards (EFS) on Claude Platform. The Verification Portal (https://portal.anthropic.com) has a question about protected health information (PHI) for our current organization. Should I answer No to get moving?

**Reply.** Do not answer No for that organization. With a BAA and Legacy ZDR, it might already hold PHI, so the no-PHI record has to stay off it. Two other actions are ruled out for the same reason: linking it from another organization, and requesting the record.

**Request.** What is this record?

**Reply.** Accepting the EFS terms gives access only to organizations that don't process PHI, and having a BAA changes nothing about that. The portal is where you confirm which organizations those are, and creating or linking an organization there usually includes the confirmation. Anthropic keeps a record of it. After that, PHI must stay out of the whole organization, and HIPAA readiness can't be turned on for it.

**Request.** Could we clear the record ourselves afterward?

**Reply.** No. Anthropic support alone can remove it, and removal can end the organization's EFS access and cause its API requests to fail.

**Request.** Then where does EFS go?

**Reply.** In a new organization. Your PHI workloads remain in the Legacy ZDR workspace, inside an organization that carries no such record. Contact your Anthropic account team about the new organization before anyone accepts the terms.